`claude auto-mode defaults` is a Claude Code command that prints the default environment entries for the auto mode classifier, the component that reviews tool calls when routine permission prompts are off.

```
claude auto-mode defaults
```

The output holds three kinds of entry. Context slots describe the organization, stack, and security posture, so that the classifier reads the other rules in that context. Trust slots name what lies inside the trust boundary. Sensitivity slots name what the protective rules treat as high-risk.